Starting a new Claude plugin takes a different path depending on where you work. Desktop app users look at the sidebar: they choose **Customize** followed by **Plugins**, or just **Plugins** when that entry appears there instead. People in claude.ai open `claude.ai/customize/plugins/yours`, the page that lists their own plugins. Both paths lead to the same control, **Add**, which opens the menu for creating a plugin, meaning a package of skills, commands, and connectors.